**Q: My action in the email-agent demo (anthropics/claude-agent-sdk-demos) saves state fine. Now how do I get my React component to show up afterwards?**

Return it in the handler's `ActionResult`. Alongside `success` and `message`, include a `components` array whose entry has an `instanceId`, a `componentId` and a `stateId`:

```typescript
const stateId = 'my_state';
// ...update and save the state...

return {
  success: true,
  message: `Added "${params.name}"`,
  components: [{
    instanceId: `comp_${Date.now()}`,
    componentId: 'my_component',
    stateId
  }]
};
```

In the demo's example, `componentId` is `'my_component'`, the key under which the component appears in the `componentRegistry` object of `client/components/custom/ComponentRegistry.ts`. The `stateId` is `'my_state'`, the `id` of the UI state template. The `instanceId` is built from `Date.now()` with a `comp_` prefix.